**A notice that others can see your data in a Claude artifact**

On opening a Claude artifact, you may be told that your data will be visible to the other people who use it. That confirmation means the artifact uses shared storage, in which all users see and work with the same data. Claude displays it the first time you use such an artifact. Storing data in artifacts, whether shared or personal, works on the web and in Claude Desktop on Pro, Max, Ultra, Team, and Enterprise plans.